**IAM roles behind two missed storage events**

IAM roles figure in two cases where you might miss the customer-owned storage events of Claude API organization webhooks (beta) and have to check for yourself. If only the roles for Transcripts and Safety Cases fail, Anthropic's daily check can still pass, so watch the bucket for those objects. If a role that gives Anthropic access is removed or changed, the check may reach no result. The sign is a `status.last_checked_at` that stops moving, and the response is to inspect those roles.